A mobile fitness app is hiring quickly, and someone types each new engineer's email address into the Claude Console by hand. The team wants its onboarding script to do that and to record how long each offer to join stays valid.

Invites in the Claude Admin API fit this. In Python, `client.organization.invites.create` takes an `email` and an organization `role`, such as `developer`. The invite that comes back has `id`, `email`, `status`, and `expires_at`, so the script can log all four. Inviting a member is a sensitive action: in a Claude Console organization it accepts only an `org:admin` access token by default. Set `ANTHROPIC_AUTH_TOKEN` and unset `ANTHROPIC_API_KEY` before running it.

```python
import anthropic

client = anthropic.Anthropic()

invite = client.organization.invites.create(email="user@example.com", role="developer")

print(f"id: {invite.id}")
print(f"email: {invite.email}")
print(f"status: {invite.status}")
print(f"expires_at: {invite.expires_at}")
```